The ib-check-deck skill's IB Terminology Reference, in the pitch-agent plugin of Anthropic's anthropics/financial-services repository, names contractions as a language pattern to avoid in investment banking (IB) materials. Its examples turn "don't" into "do not" and "won't" into "will not". The same list describes exclamation points as "Generally inappropriate for IB materials".